To learn whether a retrieval augmented generation (RAG) pipeline produces right answers, a developer can have Claude grade each output against a known good answer. The grader writes an `<explanation>`, then sets `<is_correct>` to true or false, with both elements inside `<content>` tags:

```xml
<content>
<explanation>The Generated Answer is incorrect. ...</explanation>
<is_correct>false</is_correct>
</content>
```

This method, applied to 100 questions with Claude 3.5 Sonnet judging the recorded run, is the end-to-end evaluation of the July 2, 2024 Claude Cookbook guide "Retrieval augmented generation". A full run takes a while and may hit rate limits, depending on usage tier.